A Java service whose region and credentials already resolve through the AWS default region/credential chain can reuse that chain for Claude Platform on AWS, a beta integration in the Anthropic Java SDK. The service adds `com.anthropic:anthropic-java-aws` to its build and sets `ANTHROPIC_AWS_WORKSPACE_ID` in the environment. The call that reads this variable together with the chain is `AwsBackend.fromEnv()`, and `AwsBackend.builder()` is the alternative.

```kotlin
implementation("com.anthropic:anthropic-java:3.27.0")
implementation("com.anthropic:anthropic-java-aws:3.27.0")
```